An empty `Optional` is how the Anthropic Java SDK signals that a file in the Claude Files API has no expiry. The method that returns it is `FileMetadata.expiresAt()`. The beta header changes what comes back: with `files-api-2025-04-14` on the request, the expiry value is returned only for files where it was set. For that reason, call `client.files()` without any beta header, which works from SDK version 2.56.0. A reported expiry is no guarantee that the file's data is deleted.

```java
// temporary is the FileMetadata returned by client.files().upload(...)
System.out.println(temporary.id() + " " + temporary.expiresAt());
```